**Keeping two low-quality sites out of search results**

Everything else on the web is fine. What's the minimal change to my Claude API web search tool?

Add `blocked_domains` to the tool object itself:

```json
{
  "type": "web_search_20250305",
  "name": "web_search",
  "blocked_domains": ["example.com", "example.org"]
}
```

Server tools that access the web accept this field and its counterpart, `allowed_domains`, which names the only domains Claude may reach, for example `"allowed_domains": ["example.com", "docs.python.org"]`. A request may use one of the two fields, never both.

Should you switch to an allow list later, check the Claude Console first. If your organization has an allowed list configured there, the request's `allowed_domains` must be a subset of it, and any entry outside it produces a validation error.